Among the products on Claude Marketplace, the one aimed at having people and AI agents share the running of a company's finances is Rillet. Its category on the marketplace is agentic ERP, and Claude powers it. The tagline attached to the name reads "The agentic ERP built for humans and AI agents to run finance together."